A platform engineer runs an internal gateway for a retail chain's apps and labels outgoing requests by the Claude features they use. A pricing team has begun letting Claude check many stores from one script, and he needs to know which traffic to label and with what terms.

The pricing team is using programmatic tool calling, where Claude calls tools from code inside a code execution container. Its data handling terms apply to the `/v1/messages` endpoint used with the `code_execution` tool. The feature requires tool version `code_execution_20260120` or later.

He therefore looks at the pricing team's Messages API requests that include this tool. The label carries two statuses: not eligible for zero data retention, and not eligible for HIPAA. He adds that data in the code execution containers is retained for up to 30 days.